**The Code tab in the Claude desktop app**

The Code tab, found at the top of the Claude desktop app's sidebar, is where Claude Code runs with a graphical interface. In it, you point Claude at a project folder on your computer, ask it to work on the code there, and then look over the resulting changes yourself. None of these steps involves a terminal. Using the tab calls for a Pro, Max, Ultra, Team, or Enterprise subscription.